The AirOps platform and agents are powered by Claude and supported by AirOps' team of experts, according to the company. AirOps says that they help marketers with three things: analyzing brand performance, executing strategy across key channels, and staying ahead of competition. The product is listed in the Claude Marketplace as the AirOps AI Marketing Platform.